An administrator wants to let a deploy job authenticate with its OIDC token, and she would like to set it up from a terminal. She has an Admin API key ready to paste.

That key will not work. The Claude API's Create Federation Rule endpoint does not accept Admin API keys. It requires an OAuth access token with the `org:admin` scope, which comes from `ant auth login --scope org:admin` or from a workload identity federation rule. A federation rule binds an external OIDC identity to Anthropic, and curl creates one by posting JSON with three headers:

```bash
curl https://api.anthropic.com/v1/organizations/federation_rules \
    -H 'Content-Type: application/json' \
    -H 'anthropic-version: 2026-10-21' \
    -H "Authorization: Bearer <token>" \
    -d '{
          "issuer_id": "fdis_01SDCCSbTxrXDpWc1phhtcfK",
          "match": {"claims": {"repository_owner_id": "987654321"}},
          "name": "prod-deploy-pipeline",
          "oauth_scope": "workspace:developer",
          "target": {
            "service_account_id": "svac_01SDCCSbTxrXDpWc1phhtcfK",
            "type": "service_account"
          },
          "workspace_id": "wrkspc_01AbCdEfGhJkLmNpQrStUvWx"
        }'
```

She replaces `<token>` with her OAuth access token and the sample IDs with her organization's own.